**Detecting conversation resets in the Claude Agent SDK message stream**

An app that tracks cost across a streaming input `query()` call needs to know when a command such as `/clear` restarted the running totals. The Claude Agent SDK signals each reset with a dedicated message in the stream. TypeScript code watches for `SDKConversationResetMessage`, and Python code watches for `ConversationResetMessage`. One version limit applies to Python: before v0.2.137 the iterator dropped that message and never delivered it. On those older releases, the app has to keep its own count based on the `/clear` turns it has sent.